**The return leg of the Zoom OAuth state flow**

The Zoom OAuth state flow shown in the Zoom plugin, a partner-built Claude plugin, continues after the user authorizes the app. Zoom redirects to the app's callback URL with two items in the query string: the authorization code and the same `state` value the app sent at the start. With the plugin's sample values, the redirect looks like this:

```
/callback?code=xyz&state=abc123
```

The app then retrieves the state stored in the user's session, checks `state === sessionState`, and exchanges the code for a token after that check.